Diego works on an outdoor-gear retailer's assistant and needs somewhere lasting to keep promotions and stock notes that the agent can open in any conversation. What he needs is a memory store in Claude Managed Agents: a container of files that persists across sessions and appears to the agent under `/mnt/memory/`. He creates it with the Anthropic Python SDK by giving a name and a description:

```python
from anthropic import Anthropic

client = Anthropic()
catalog = client.beta.memory_stores.create(
    name="Product Catalog Notes",
    description="Current promotions, sizing guidance, and stock notes.",
)
```

Afterwards `catalog.id` identifies the store when he attaches it to sessions. His API key needs access to the Claude Managed Agents beta, and memory store methods require a recent SDK release (`anthropic>=0.91.0`). The SDK adds the required `anthropic-beta` header automatically for methods under `client.beta`. The API may change before general availability.